Access token validation is a mandatory step for servers in Model Context Protocol (MCP) authorization, version 2026-07-28. An MCP server MUST validate the access token before it processes a request, and the check has to confirm that the token was issued specifically for that MCP server. The server also MUST take all necessary steps to ensure that no data is returned to unauthorized parties.